**Making Terraform use a locally built Anthropic provider**

Running a local build of the Anthropic Terraform provider takes two steps. Building comes first, with `scripts/build-provider` from the anthropics/terraform-provider-anthropic checkout. Terraform then has to be told where that checkout is, which is done in `~/.terraformrc`, created if it does not exist. Its `provider_installation` block holds `direct {}` and maps the provider address to the repository path through `dev_overrides`, along these lines:

```hcl
  provider_installation {
    dev_overrides {
      "anthropics/anthropic" = "/local/path/to/this/repo"
    }
    direct {}
  }
```